**Q: I opened the Checks tab of a model made with Anthropic's 3-statement-model skill and it's full of colored cells, some lighter than others. How should I read them?**

The fills come from conditional formatting rules in the formatting reference of the 3-statement-model skill, in the GitHub repository anthropics/financial-services. There are two groups.

Cells that hold a status indicator get a green fill when they contain a pass indicator, a red fill when they contain a fail indicator and a yellow fill when they contain a warning.

Difference cells use the lighter shades. A difference equal to 0 gets a light green fill, and a difference not equal to 0 gets a light red fill. A light red cell on the Checks tab therefore shows a non-zero difference.